**Q: I've run paid campaigns for years and assumed the Anry plugin for Claude is only about on-site leaks and ad spend. Is that all it covers?**

No, its scope is wider than that. Besides connecting Claude to your website and ads, the Anry plugin from Flowganise Pty Ltd, by its Claude marketplace listing, covers two more areas. One is what AI assistants answer about your business. The other is how your business is found on Google. The listing adds that this comes with the playbooks Anry's own analysts reason from. So the Anry plugin is described as handling AI assistant answers and Google discovery alongside its analysis of where customers are lost.